**Moving from Claude Opus 5 to Opus 5.6, and most of our input is served from the prompt cache. Do cached tokens drop by the same 20% as base input?**

They drop further, because the cache hit multiplier depends on the model. Opus 5 charges 0.1x of its $5 base input price, or $0.50 per million tokens (MTok). Opus 5.6 charges 0.05x of $4, or $0.20.

These models have reduced multipliers:

- **0.025x:** Claude Fable 5.2 and Mythos 5.2 ($0.20/MTok); Claude Fable 5.1 and Mythos 5.1 ($0.25/MTok)
- **0.05x:** Claude Opus 5.6 and Opus 5.5 ($0.20/MTok); Claude Sonnet 5.6 and Sonnet 5.5 ($0.10/MTok)

Every other Claude model, including Opus 5, Sonnet 5 and Fable 5, bills a cache hit at 0.1x base input.